Friday's upgrade of self-hosted Claude Managed Agents went badly for a veterinary clinic network, so the on-call developer is returning the appointment assistant to release 0.14.0 on Docker Compose. Her rollback checklist refers to the `cma-server` service and the `cma-server-admin` command, and neither name belongs to the release she is going back to.

A rollback has to use the old release's names in every command. Two renames matter:

| Rolling back to | Current name | Name to use |
| --- | --- | --- |
| 0.15.0 or earlier | `cma-server` (Compose service) | `cma-onprem` |
| 0.14.0 or earlier | `cma-server-admin` (command) | `cma-onprem-admin` |

Release 0.14.0 falls under both rows, so she writes `cma-onprem` for the service and `cma-onprem-admin` for the command. A team rolling back to 0.15.0 would change only the Compose service name.